**Q: I'm fairly sure `/mcp` lists servers that come bundled with plugins, not only the ones I added myself. Is that right?**

Yes. In Claude Code, the `/mcp` command shows all MCP (Model Context Protocol) servers, and that includes the ones plugins provide. The mcp-integration skill in the plugin-dev plugin, found in anthropics/claude-plugins-official, relies on the command in several places. During local testing you run `/mcp` to verify that your plugin's server appears. Its validation checklist asks whether the tools appear in `/mcp` output. And when tools seem to be missing, one of its troubleshooting steps is to run `/mcp` to see which tools are available.